**After approving a paused custom tool call in my Go event loop for Claude Managed Agents, do I then execute the tool myself? The session tool runner is also running.**

No. Once the session tool runner (`client.Beta.Sessions.Events.NewToolRunner`) is active, it executes allowed custom tool calls and sends their results. Your loop stops at the decision.

Three things remain in your loop: sending the `user.message`, showing the agent's messages, and the `ask` branch, which answers calls paused for your decision. That branch sends a confirmation event built like this, where `current` is the paused event and `result` is allow or deny:

```go
OfUserToolConfirmation: &anthropic.BetaManagedAgentsUserToolConfirmationEventParams{
    ToolUseID: current.ID,
    Result:    result,
},
```

Remove any code in the loop that runs the tool. Use the latest SDK as well, since an older runner can run a call that was denied.